A skill that triggers too often, loading for queries it has nothing to do with, can be reined in by stating what it is not for. In Anthropic's guide to building skills for Claude, a sample description offers advanced data analysis for CSV files, namely statistical modeling, regression and clustering, and ends with "Do NOT use for simple data exploration (use data-viz skill instead)." The guide's term for this kind of exclusion is a negative trigger.